A key-policy problem on Claude Platform on AWS surfaces as an error on the request that attaches a customer-managed encryption key to a Workspace. The reason is timing: on that platform, validation of the key against the Workspace takes place during attachment. The field through which the key is attached is `external_key_id`, which the Anthropic Terraform provider's `anthropic_beta_workspace` data source lists among its attributes.